Before the stored credentials of a compromised MCP tunnel in Claude Enterprise are erased, whatever that install could still run has to be handled. How you do it depends on the tool that deployed the tunnel stack. When the stack came from manifests, go through the ones belonging to this install and remove their resources from the cluster, and only then move on to the credentials. That's the rule for installs made with `kubectl apply`.